Google Business Profile by Markifact is a plugin listed in the Claude marketplace on claude.com. It lets a user manage Google Business Profile reviews, posts and profiles from within Claude. The listing opens its description with the line "Manage reviews, posts and profiles in Claude." Markifact is the company named as the maker in the plugin's title, and the listing refers to the underlying integration as Markifact's Google Business Profile MCP.